**Worked example: planning a call for one day of per-user activity with the Claude API**

A developer is asked to find out what activity each user had on one particular day, using the Claude API's organization analytics. She works through four questions before writing any code.

*Which operation fits?* The request is about individual users and a single day. List User Activity, documented on the Users page of the organization analytics reference, matches on both counts, because it gets per-user activity for a given day.

*What does she call?* She notes the HTTP method and the path together:

```
GET /v1/organizations/analytics/users
```

Read from left to right, the path runs `v1`, `organizations`, `analytics` and `users`. The method is `GET`.

*Can she assume one response holds everything?* She can't, since List User Activity uses cursor-based pagination. With this style of paging, a list arrives in pages, and a cursor, which is a marker of position in the list, lets the client continue from where the last page ended. She therefore plans for her code to follow the cursor from page to page until the day's users are all collected.

*What is the scope of the result?* Once the pages are joined, she has activity listed per user for the day in question. She labels her report with that day, because a given day is the period that `GET /v1/organizations/analytics/users` is documented to cover.